**`authorization_check_unavailable`**

`authorization_check_unavailable` is one of the error codes that the Claude API's Download Eligibility List endpoint can return, and it comes with HTTP status 503. The code appears in the response body as the value of `error.details.error_code`. Download Eligibility List retrieves the file of one eligibility list version, is in beta, and accepts calls only from platforms that Anthropic has approved for this.